**Per-message effort change and the prompt cache**

A per-message effort change on the Claude Messages API left the prompt cache intact in Anthropic's test of October 20, 2026. On Claude Fable 5.1, Claude Opus 5.5, Claude Sonnet 5.5 and Claude Haiku 5.5, the request read all 101,000 tokens of a cached conversation and wrote none, matching an unchanged request. The conversation included a 20,000-token system prompt and used the 5-minute cache, a cache breakpoint on the system prompt, automatic caching, adaptive thinking and no tools.